**Can Claude save user details for later sessions?**

User data should be saved only after the developer has checked data privacy regulations, namely GDPR and CCPA, and with care around personally identifiable information (PII). For credentials the answer is a flat no, because passwords, tokens, API keys and other secrets never belong in the saved files. These rules matter since anything written there persists beyond the conversation. They apply to the client-side Claude API feature that stores and retrieves files in a `/memories` directory, the memory tool.